**How to record which machine a Claude Code session ran on**

These steps assume that Claude Code already exports OpenTelemetry data and is v2.1.326 or later.

1. **Set the variable in a place that counts.** Put `OTEL_RESOURCE_INCLUDE_HOST` under `env` in managed settings or user settings, or export it in the shell that launches `claude`. Project and local settings alone don't turn it on.

   ```json
   {
     "env": {
       "OTEL_RESOURCE_INCLUDE_HOST": "1"
     }
   }
   ```

2. **Look for an existing `0`.** A `0` in a managed or user settings file beats a `1` from your shell or from a lower-precedence file. Edit that value, or ask your administrator when it sits in managed settings.

3. **Start a new session.** Claude Code reads the variable a single time, at startup.

4. **Inspect the resource block.** Metrics, events, and traces (beta) now carry `host.name` and `host.id` there. Metric datapoints don't carry them.

`host.name` holds the host name. `host.id` holds the machine ID assigned by the operating system, sent without hashing:

| Operating system | Value of `host.id` |
| - | - |
| Linux | Contents of `/etc/machine-id` |
| macOS | `IOPlatformUUID` |
| Windows | `MachineGuid` registry value |

Claude Code omits `host.id` when no ID is readable, as happens in a container built from an image without a machine ID.

Both attributes describe wherever Claude Code itself runs. Inside a container, `host.name` is therefore the container's host name. To identify the machine underneath, declare its name yourself in `OTEL_RESOURCE_ATTRIBUTES`.